When the Claude API Python SDK rejects a long non-streaming request with `ValueError`, having estimated that it will take more than about 10 minutes, there are three ways past the check. Two of them switch the call to streaming: pass `stream=True` to `messages.create()`, or use the `messages.stream()` helper. The third is to override `timeout` explicitly. With the helper, the complete message is still available:

```python
with client.messages.stream(
    model="claude-opus-5-6",
    max_tokens=64000,
    messages=[{"role": "user", "content": "Write a story"}]
) as stream:
    final_message = stream.get_final_message()
```